**Slightly philosophical: if the Compliance API serves the Access Transparency log and also the proofs, isn't the verifier just taking the API's word for everything?**

It isn't, because `axt-verify` gets its trust anchors elsewhere. The tool is Anthropic's open-source verifier for the transparency log (in beta), a single Go binary that runs on your own infrastructure.

The log signing keys are built into each release, so it never asks the API which key to trust. The expected origin, the string that identifies your organization's log, is derived from the organization UUID that you take from the Claude Console and pass with `--org`. Any checkpoint whose origin line differs is rejected.

Built-in keys have a maintenance consequence: when Anthropic rotates a key, you upgrade on the switch date to the release that carries the new one.